# Risk register: SDK upgrade changes that compile and run but behave differently

Each entry concerns a move to Claude API version `2026-10-21` with the Anthropic C# v13, Go v2 or Java v3 SDK, where unchanged code and unchanged variables can produce a different result.

**R1. Go: the profile starts winning.** A client built with `option.WithProfile`, `option.WithConfig` or `option.WithFederationTokenProvider` lost to `ANTHROPIC_API_KEY` or `ANTHROPIC_AUTH_TOKEN` in v1. In v2 the one option passed is used, with no credential taken from the environment or a profile on disk. *Check:* hosts that relied on a variable to override the option.

**R2. Go: dormant variables wake up.** `ANTHROPIC_CUSTOM_HEADERS` and `ANTHROPIC_WEBHOOK_SIGNING_KEY` reach every client from `anthropic.NewClient`. Version 1 consulted them only when the environment and on-disk profiles held no credential. *Check:* leftover values.

**R3. Java: `fromEnv()` stops contributing.** Once a builder has a credential, `fromEnv()` adds none, regardless of call order. In v2, what it found could be sent too, or instead. *Check:* builders that mix both styles.

**R4. Java and C#: blank means absent.** Java's `fromEnv()` skips an empty key or token in a variable or system property, where v2 used the empty value. C# v13 likewise counts an empty `ANTHROPIC_API_KEY` or `ANTHROPIC_AUTH_TOKEN` as unset. *Check:* which later match the lookup now reaches.

**R5. C#: code shuts out the environment.** A credential passed in code means no credential variable or on-disk profile is read. Similarly, `AnthropicCredentials.Resolve(profile: "name")` now yields that profile's credentials with `ANTHROPIC_API_KEY` or `ANTHROPIC_AUTH_TOKEN` set. *Check:* that named profiles hold the intended credentials.